Claude Platform's Rate Limits API handles rate limits from code instead of the Claude Console. It reads the current rate limits of the organization, reads those of its workspaces, and sets workspace rate limits. One behavior needs care: a workspace limit above the organization's limit is accepted and stored, but enforcement uses whichever of the two values is lower.